"Troubleshoot a Problem" is Option 2 of the scientific-problem-selection skill, which is part of the bio-research plugin in Anthropic's anthropics/knowledge-work-plugins repository. After the user describes a problem briefly, Claude is told to write a summary that notes the context of the project, highlights the problem's core essence, and raises additional questions that seem important to discuss. It then asks for three things: the overall goal of the project (if that has not been discussed before), what exactly went wrong, and the user's current ideas for fixing it.